Graphite Reviewer, Graphite's Claude-powered AI code reviewer, gave actionable feedback on one in five pull requests at the time of Anthropic's Graphite case study. The case study described that rate as nearing what it called the industry standard, under which one in three pull requests receives comments from human reviewers.